**Q: Our system prompt opens with the current time and a request ID for debugging. It's one tiny line, so Claude's prompt cache should still cover the rest, right?**

No. Prompt caching on the Claude API matches on the prefix, the part at the start of the prompt, and the savings last only while that prefix stays identical. A timestamp or request ID at the top of the system prompt changes the prefix on every request, so it no longer matches what was written to the cache.

Reorder the prompt: put static content first, mark its end with an explicit cache breakpoint, and place whatever varies after it, in the newest user turn. In Python, with `prompt` holding only static text:

```python
system = [{"type": "text", "text": prompt, "cache_control": {"type": "ephemeral"}}]
```